Manufacturing, sales and purchase orders can be created from documents that a product business already handles: photographed production sheets, emails containing orders, and quotes from suppliers. The conversion happens in Claude, working with the business's inventory management software. The Claude marketplace listing that describes this paperwork-to-orders feature is the one for Katana Cloud Inventory.